An operations engineer is moving a finance chat demo to a hosting platform with no persistent disk, so the server can't count on finding the file that identifies its agent. The CopilotKit finance assistant quickstart (anthropics/claude-quickstarts) covers this case with three server environment variables:

- `ANTHROPIC_ENVIRONMENT_ID`
- `ANTHROPIC_AGENT_ID`
- `ANTHROPIC_AGENT_VERSION`, an integer

By default the server reads these values from `claude-lock.json`, the lockfile written by `ant apply`. It also prints the agent ID, version and environment ID at startup, so the engineer can copy them from either place into the platform's env config.

Two rules apply. The variables count only when the lockfile is absent. They must also be set together, because setting only some of them is a boot error.